A developer who wants to improve a Claude prompt but has no clear criteria for success, no way to test results empirically, or no draft prompt should set those up first. Prompt improvement comes afterward. For help with the criteria and the tests, the Claude documentation page to read is titled "Define success criteria and build evaluations."